**Q: I remember an Agent SDK credit being announced in June. These monthly API credits are that thing under a new name, right?**

They're not the same. The Agent SDK credit announced in June isn't available. What Max, Ultra, and Team plans include is a monthly API credit for the Claude Platform, and its coverage spans the Claude API, Claude Managed Agents, and the Claude Agent SDK.

You claim it into a Claude Console organization by linking that organization to your plan from the billing settings on claude.ai. If Agent SDK work was your goal, the API credits do pay for it when you run the SDK yourself with an API key from the linked organization. Signed in with your Claude plan, the SDK draws on plan usage limits instead.